**`claude-lock.json` and the working directory**

`claude-lock.json` records the ID of each Claude Managed Agents resource that the Anthropic CLI's `ant apply` (2.18.0 or later) manages. Later runs consult it and update those same resources, which prevents duplicates. The first run creates it in whatever directory the command is run from, so start from the repo root. Commit the file alongside the resource definitions. With it in place, a bare command reconciles every file it already tracks:

```sh
ant apply
```